# Three ways to put prose on an html-plan page, compared

Plans made with the html-plan plugin (GitHub repository anthropics/claude-plugins-community) consist mostly of claims and exhibits such as mockups and code. Its skill offers three further containers for text, and they differ in purpose, length and standing.

| | `doc-note` | `doc-draft` | Plain cards |
|---|---|---|---|
| Purpose | a risk for the reader to weigh | long text the reader should edit | a few steps in order |
| Placement or form | under an exhibit | a block with `id` and `label` | ordinary `div` markup |
| Length | one or two sentences | long | a heading and paragraph per step |

A `doc-note` takes one of five tones. The template reads `<doc-note tone="info|warn|risk|ok|idea"><strong>Risk</strong> One or two sentences.</doc-note>`.

A `doc-draft` invites the reader to change the wording, and the edit is returned as a diff. The blocks reference illustrates it with a failure message:

```html
<doc-draft id="copy" label="The failure notice">
<script type="text/plain">
We tried 3 times. It is in Scheduled.
</script>
</doc-draft>
```

Cards need no custom element. For a short ordered sequence the reference prescribes `<div class="cols"><div class="card"><h4>1 · Reader</h4><p>…</p></div>…</div>`.

Standing separates the first two as well. `doc-note` is described among the main blocks, whereas `doc-draft` is one of three extras in the runtime, alongside `doc-flow` and `doc-tree`. Authors are told to reach for those extras only when nothing in the main set fits.